Jonas finished the consent screen and setup endpoint for his expense-tracking connector, then opened the auto-connect setup in Claude expecting a button that registers the issuer for him. No **Connect** button appears.

That button starts express admin setup for Enterprise Managed Auth (Claude Team and Enterprise plans), in which an administrator approves one consent screen and Claude sends the issuer URL to the product. When it's missing, Jonas should check two things in his authorization server metadata:

- `scopes_supported` lists the `ema_issuer:manage` scope.
- If he uses Claude's Client ID Metadata Document, `token_endpoint_auth_methods_supported` lists `none`.

The second check applies only under that condition. A builder who prefers not to advertise the scope can email `mcp-review@anthropic.com` to have the listing marked instead.